An online shop's catalog tool delegates each product to a helper agent for a rewritten description. With 40 products in one session, the developer assumes that finished helpers make room for new ones automatically.

They don't. A Claude Managed Agents (beta) session can have at most 25 child threads at a time, a child thread being any thread other than the primary one. Idle threads keep counting until you archive them, so the tool should archive each helper's thread once its work is complete. In Python:

```python
archived = client.beta.sessions.threads.archive(thread.id, session_id=session.id)
```

Archiving succeeds only when the thread is `idle`. When tallying against the 25, leave out the primary thread, which doesn't count. Advisor consultation threads are exempt from the limit, and so are the threads of a workflow run.